Dwayne builds a tool that feeds long court transcripts to Claude for summaries. He has two questions about each candidate model: how much text can go in, and how high he may set the limit in his request. The Anthropic Terraform provider's `anthropic_models` data source answers them with two similarly named Number attributes on every entry in its `items` list.

`max_input_tokens` is the model's maximum input context window size, measured in tokens. It is the figure to compare with the length of a transcript. `max_tokens` is the maximum value allowed for the `max_tokens` parameter when using that model, so it is the ceiling for the number that he puts in that parameter. Both attributes are read-only and are reported per model, so Dwayne reads the pair from the entry for whichever model he picks.